Listing the primary skill again among the chained skills would be redundant, so the Zoom plugin's example `zoom-general` router (knowledge-work-plugins repository) gathers chained skills in a `Set` and deletes the primary at the end. Along the way, authentication help is attached as `zoom-oauth` whenever the query signals OAuth, REST API, MCP, webhooks, websockets, phone, team chat or virtual agent. A mention of Rivet attaches the optional server framework skill `rivet-sdk`. All of this happens inside `buildChain`.

```ts
function buildChain(primary: SkillId, s: Signals): SkillId[] {
  const chain = new Set<SkillId>();
  // ...
  // Avoid redundant primary in chain.
  chain.delete(primary);

  return [...chain];
}
```